The five-dimension limit on `group_by` in the Usage and Cost Analytics API treats projects and project tags differently: `claude_project_id` counts toward the five, and project tags don't. A request that groups by project or project tag has one more restriction. It can't also group by `rbac_group_id` or filter with `rbac_group_ids`, and trying either returns a `400` error. These rules apply to project and project tag reporting, in beta under the header `analytics-usage-cost-2026-08-24`.